**Pass/fail eval of a Claude API prompt, 25 cases, each run twice. How noisy?**

About ±14 points. For a pass-rate metric, the noise floor (the half-width of the paired-difference 95% confidence interval) is roughly `1/sqrt(n·R)`, where n is the number of cases and R is the number of reps per case.

With 25 cases × 2 reps, n·R is 50, and the formula gives about ±14 points. With 100 cases × 2 reps, n·R is 200, and it gives about ±7 points. Because of the square root, four times as many cases only halved the noise floor. At your current size, a prompt change that moves the pass rate by 10 points falls inside the noise.